**Starting a new service from last quarter's template**

To launch a container image auditing service, Jun copies a project skeleton from another team at his verified security company. The skeleton hard-codes `claude-mythos-5`, and he assumes that this is the newest model in its line.

It has a successor. Claude Mythos 5.2 is the current Mythos model, while Claude Mythos 5 remains Active (verification required) with retirement no sooner than June 9, 2027. Before building on the template, Jun should read the migration guide section that covers what changes when moving from Claude Mythos 5 to Claude Mythos 5.2:

https://platform.claude.com/docs/en/models/fable-5-2/migration-guide#migrating-from-claude-mythos-5-to-claude-mythos-5-2

The guidance sits within the Claude Fable 5.2 migration guide. Specs and resources for the newer model are on its overview page at https://platform.claude.com/docs/en/models/mythos-5-2/overview.